**`Timeout` and its `read` value on streaming requests in Java**

A `Timeout` object built with `read(...)` changes how long a started stream may go without data in the Anthropic Java SDK. Normally such a stream fails once 5 minutes pass with nothing received. Pass the object as the `timeout` of the streaming Claude API request. This one raises the limit to 15 minutes:

```java
Timeout.builder().read(Duration.ofMinutes(15)).build()
```

Giving `read` the value `Duration.ZERO` removes the limit altogether.